**Automatic cleanup that counts past idle time**

Say a self-hosted Claude Managed Agents cluster on Kubernetes has sandboxes that stopped a month ago, for sessions that were never archived. An operator turns on age-based cleanup with a limit of 14 days. Those old `/workspace` volumes already qualify, because stopped days from before the change are counted, and the dispatcher can begin removing them about 5 minutes after the change is applied. The limit lives in `cma-values.yaml` as `dispatcher.retentionDays`, and its default of `0` means no such cleanup happens.